**Managed settings that wait for the next session start**

`forceRemoteSettingsRefresh` and `requiredMinimumVersion` are two Claude Code managed settings keys whose changes take effect only at the next session start. Some server-managed settings and some user-editable keys behave the same way. They are exceptions to the general rule, under which most policy changes reach a running session without a restart, on the schedule of the delivery mechanism: hourly polling for server-managed settings, a check every 30 minutes for MDM, OS-level policy, and the HKCU registry, and a reload on change for files.